**Q: Am I right that Integration Considerations has to stay in the S&P Global Corp Dev tear sheet even when space is tight?**

Yes. In the Corporate Development (Corp Dev) template of the S&P Global plugin's tear-sheet skill (anthropics/financial-services repository), Integration Considerations is section 8 and is marked "Required section — do not cut." The template calls it the analytical capstone of the tear sheet. It consists of 3-4 substantive bullets, each a synthesized observation drawn from the rest of the target profile. Because these bullets are synthesis, the template also requires that they be labeled clearly as analytical observations, not presented as facts from the data source.